**How does the Bedrock service role work for Claude in Amazon Bedrock?**

*I want long-lived access to Claude on `bedrock-mantle` using whatever method is recommended. What do I ask our AWS admin for?*

Ask for a Bedrock service role. Used with AWS-managed keys, it is the recommended authentication path for Claude in Amazon Bedrock and offers the most secure, long-lived access.

Your administrator has two jobs: provision the service role, then grant developers the `iam:PassRole` permission on that role's ARN. Your part is to pass the role. When you call the API, Bedrock assumes the service role on your behalf. The Amazon Bedrock documentation at `https://docs.aws.amazon.com/bedrock/latest/userguide/bedrock-mantle.html` explains how to associate the role with your requests.